**Are Claude Desktop's MCP logs only for crashes?**

*I always assumed the Model Context Protocol (MCP) log files in Claude Desktop just record errors when something blows up. My server doesn't crash, it just seems misconfigured. Is it even worth opening them?*

Yes, open them, because they record more than failures. Claude Desktop's MCP logs capture four kinds of information:

- server connection events
- configuration issues
- runtime errors
- message exchanges

A configuration problem is therefore something these logs cover, and the connection events and message exchanges help when nothing has crashed. On macOS you can read them with:

```bash
tail -n 20 -F ~/Library/Logs/Claude/mcp*.log
```

Windows keeps the files in `%APPDATA%\Claude\logs`, and Linux keeps them in `~/.config/Claude/logs`.